Entities, schema fields, documents and metadata observations each appear in a tool name within one Claude marketplace plugin: `get_entities`, `list_schema_fields`, `grep_documents` and `note_metadata_observation`. A fifth tool, `get_me`, is on the same list. The plugin in question is DataHub, whose MCP server makes these tools available to AI agents working with an organization's data.